**Q: One `messages->create()` call in PHP, but my timing middleware printed three lines. Bug? And is there a way for middleware to trigger a retry on purpose?**

Not a bug. In the Anthropic PHP SDK, middleware lives inside the retry loop and executes once per HTTP attempt rather than once per method call. The default is up to two retries, three attempts in all, so three lines fits a request that was retried twice.

To trigger a retry deliberately, throw `Anthropic\Core\Exceptions\RetryableException` from the middleware. The SDK retries the attempt, and when no retries are left it throws that same exception to your code unchanged. Most other exceptions from middleware also arrive unchanged; the other special case is a PSR-18 `ClientExceptionInterface`, which surfaces as `APIConnectionException`.